A runbook covering both emergency shutdown and planned retirement of a Claude Platform MCP tunnel (research preview) needs a single stop command on Helm:

```bash
helm uninstall mcp-tunnel -n mcp-tunnel
```

On Docker Compose the same runbook needs two entries. Planned retirement takes plain `docker compose down`, while the entry for a suspected breach is `docker compose down --timeout 0`. Such a runbook does not cover Claude Enterprise, whose steps are separate.